In Anthropic's May 2026 Claude Cowork usage study, category labels were applied by an automated system rather than a human reviewer. Anthropic cautioned that any classifier, meaning a system that assigns items to categories, could have errors. It added that where a session could plausibly fit more than one of the 20 categories, the result depended on the definitions written into the taxonomy.